`--ingest-only` is a flag of `scripts/fetch-reference.js` in the fraud-detection skill of Anthropic's healthcare repository. It tests a new reference source's read_csv options against files that are already cached, without downloading them again:

```
node scripts/fetch-reference.js <q> <name> --ingest-only
```

After that test, the last step in adding a dataset is documentation. Its per-source quirk is recorded in `scripts/CLAUDE.md`, and its detector mapping is recorded in REFERENCE-DATA.md.